A backend engineer has built a search step that pulls the most useful passages out of a financial report for any question. Now he has a question string and a few passages, and he is unsure how to lay them out in the prompt he sends to Claude.

He is assembling a Retrieval Augmented Generation (RAG) prompt, in which only the relevant chunks (smaller pieces of the document) are included. One layout places the user's question inside `user_question` tags and the selected chunks inside `financial_document` tags:

```
Answer the user's question about the financial document.

<user_question>
What risks does this company face?
</user_question>

<financial_document>
(text of the relevant chunks, such as "Risk Factors")
</financial_document>
```

If the report was split into six chunks, the `financial_document` tags hold only the ones relevant to this question, and the others stay out of the prompt.